Hoping that half-finished work is usually good enough, a restaurant point-of-sale vendor ships whatever its coding agent has changed when a turn runs out of room. The limit in play is the output cap, the most tokens a turn may produce.

Anthropic's cap benchmark used about 130 repository tasks, a plain API agent loop and one attempt per task. A Claude Opus 5.5 or Claude Fable 5.2 turn that reached the cap ended its attempt. At 16,384 tokens, the cap ended 226 Claude Fable 5.2 attempts, of which 20 still passed. It ended 117 Claude Fable 5.1 attempts (9 passed) and 66 Claude Opus 5.5 attempts (1 passed). For all three models, a cut-off attempt rarely succeeded. The vendor should treat such an attempt as a probable failure and test a higher cap such as 64,000.